**How tightly to match the caller**

Chidi operates the OAuth server at a travel agency and is writing the rule that tells his company's Claude tokens apart from everyone else's. He wants to know the strictest option and the least he's allowed to do.

Claude Tag's Federated agent access requires a subject check on every identity token, the short-lived signed JWT that Claude presents. The strongest form accepts only the exact subjects of your own agents. The minimum form requires the subject to start with your **Subject prefix**, and the trailing `/agent/` must be included:

```
wimse://identity.anthropic.com/org/<your organization ID>/agent/
```

Chidi has an alternative. A gateway, an authorization server, or a Google Cloud attribute condition can pin the `iss` and `tenant` claims instead, since `tenant` carries the same organization ID. That option is offered for those three, and an AWS trust policy is not among them.